**Finding the load level where an MCP server degrades**

To learn where an MCP server's latency or error count starts rising, one fixed concurrency or call rate is not enough, because it measures behavior at just one load level. The measurement needs several rising levels, one after another, with figures for each. The MCP Inspector does this inside a single load run through stepped and ramped load, which yields one summary row per stage. Its CLI sets the levels with `--load-steps` or `--load-ramp`, and the web client's load test panel accepts comma-separated **Steps**.